The published clinical guidelines that a board examiner would use are also the yardstick in one simulated clinic for medical students. An agentic grader applies them at the end, to the full encounter, after the student has worked through history-taking, lab orders, imaging, diagnosis and a treatment prescription for a simulated patient. This is how practice and assessment work in Medkit, Bedirhan Keskin's winning entry in the Built with Opus 4.7 hackathon.